Weeks ago, machine learning engineer Gabriela authenticated with `ant auth login`, the sign-in command of the Claude Platform CLI. Today Claude Code says her Anthropic profile login has expired, and she is considering deleting the profile to start over.

Claude Code can renew it in place. This applies to an Anthropic credential profile written by `ant auth login` or by the keyless Console sign-in, which is signing in without an API key. On a machine that offers the keyless sign-in, Gabriela does the following:

1. Run `/login` in Claude Code.
2. Choose the Anthropic Console account.
3. Choose **Sign in with your Console account**.

Claude Code replaces the expired credential in that profile. If her organization has turned off sign-ins without an API key, she switches to an API key instead.